**`--set setup.force=true` makes setup run again**

`--set setup.force=true` forces the setup component of Anthropic's MCP tunnel Helm chart to re-run during an upgrade, which it otherwise skips. Token rotation under programmatic access depends on it: increment `tunnel.tokenVersion` in `values.yaml`, then upgrade with the flag. Programmatic access means that setup authenticates with Workload Identity Federation, so no API token exists to revoke. MCP tunnels on Claude Platform are in research preview.

```bash
helm upgrade mcp-tunnel \
  oci://us-docker.pkg.dev/anthropic-public-registry/charts/mcp-tunnel \
  --version 2.1.0 \
  -n mcp-tunnel \
  -f values.yaml \
  --set setup.force=true
```